Ingrid runs a tutoring app that sends the same long course handbook to Claude with each student question. She wants that repeated material kept for an hour, and she would like caching to happen automatically.

Cache control is the relevant feature, and the Anthropic TypeScript SDK (anthropic-sdk-typescript) gained what she needs in two steps. Version 0.60.0 (2025-08-13) made cache control with a 1-hour TTL generally available. TTL means time to live, the period for which a cached entry lasts. Version 0.78.0 (2026-02-19) added top-level cache control, also called automatic caching.

Her app currently uses 0.65.0, which already includes the generally available 1-hour TTL but is older than automatic caching. To use top-level cache control, Ingrid moves to 0.78.0 or later.